**Pre-launch checklist: a Python chat relay for Claude Managed Agents**

Work through these items before connecting a messaging front end to a Managed Agents session with the Python SDK (`client.beta.sessions`).

**Outbound messages**

- [ ] The relay forwards follow-up messages immediately. Holding them until the agent replies is unnecessary, since the server queues user events and handles them in order.
- [ ] A 400 on `user.message` is handled. It occurs when the session shows `stop_reason: requires_action` (a call awaits the client) or `budget_reached` (paused at its budget), where only settle events such as tool results, tool confirmations and interrupts go through. With async tools, a session waiting on the client usually takes the message.

**Inbound events**

- [ ] Every connection reads events through a generator that joins the history to the live SSE stream:

```python
def connect_with_consolidation(client, session_id):
    stream = client.beta.sessions.events.stream(session_id=session_id)
    history = client.beta.sessions.events.list(session_id=session_id)

    seen = set()
    for ev in history:
        if not ev.processed_at:
            continue
        seen.add(ev.id)
        yield ev
    for ev in stream:
        if ev.id not in seen:
            seen.add(ev.id)
            yield ev
```

- [ ] The first loop skips entries without `processed_at` and remembers the IDs of the rest; the second yields only IDs missing from `seen`.

**Calls found after a reconnect**

- [ ] The relay keeps its own record of each call it starts.
- [ ] A call in the history that already has a result is not started.
- [ ] A call that the record lists as started is not started a second time.
- [ ] Every remaining call in the history is answered.